**`reader.is_encrypted` and `reader.decrypt()` in pypdf**

pypdf's `PdfReader` is the class that the PDF skill's advanced reference (`skills/pdf/REFERENCE.md` in Anthropic's anthropics/skills repository) uses for password-protected PDFs. The example opens the file, checks `reader.is_encrypted`, and calls `reader.decrypt("password")` only when that check is true. All of it sits in a try/except block, so an exception prints "Failed to decrypt" along with the error.

```python
from pypdf import PdfReader

try:
    reader = PdfReader("encrypted.pdf")
    if reader.is_encrypted:
        reader.decrypt("password")
except Exception as e:
    print(f"Failed to decrypt: {e}")
```